A wrist injury has left Odile, a data engineer, typing as little as she can. She still wants to hand several tasks to Claude Code at once and answer the sessions that come back with questions.

Agent view suits her because it takes spoken input. It is the research-preview screen, opened with `claude agents`, that lists background sessions and shows which ones need a response. Claude Code v2.1.145 added voice dictation support in two places there. One is the dispatch input at the bottom of the screen, where a prompt describes a new task and starts a session. The other is the reply input in the peek panel, which is used to check on a session and answer it. With v2.1.145 or later, Odile can dictate both new tasks and replies.